**Briefing for RevOps: Lusha's Claude Plugin, CRM Records and Audits**

**Subject.** Lusha is available in the Claude marketplace as a plugin that finds and enriches B2B contacts and companies. Its listing says that when a user asks Claude for a contact, Lusha supplies the verified business email, the direct dial, company details and dated buying signals, which are events such as a funding round or a job change.

**Effect on CRM data.** The plugin fills in emails, phones and firmographics (descriptive company facts) that records are missing. It can then push the records to one of five named systems: Salesforce, HubSpot, Zoho, Pipedrive or SalesLoft. If Lusha has no match, waterfall enrichment brings in additional sources.

**Tools beyond search and prospecting.** Six tools carry the signals prefix. For contacts they are `signals_contacts_get`, `signals_contacts_search` and `signals_contact_filters`, and for companies they are `signals_companies_get`, `signals_companies_search` and `signals_company_filters`. Four are recommendation tools: `recommendations_contacts`, `recommendations_contacts_filters`, `recommendations_companies` and `recommendations_companies_filters`. The plugin also lists `account_usage`, `purchase_options` and `website_visits_search`.

**Audit and certification claims.** Lusha states in its listing that it has been independently audited for SOC 2 Type II, ISO 27001, ISO 27701 and ISO 42001. The two privacy laws it mentions are worded differently, since Lusha is described as GDPR "certified" and CCPA "validated."